**Q: Am I right that `created_at` on a Claude Tag Slack workspace stays put even when someone edits its settings?**

Yes. In the `anthropic_beta_claude_tag_slack_workspaces` data source of the Anthropic Terraform provider (public beta), `created_at` is the time the workspace was set up, by whichever route that happened. It does not change for as long as the workspace's `id` does not. That `id`, which starts with `slws_`, holds steady while the workspace remains set up, and a workspace gets a new one when it is removed and set up again. The timestamp that moves on every change to a setting is a different attribute, `updated_at`.